# Product requirements: task intake screen for a Claude Sonnet 5 coding agent

**Background.** Coding agents come in two styles. An autonomous, asynchronous agent receives a single user turn and works on its own. An interactive, synchronous agent exchanges several turns with the user. Token usage and behavior can differ between them. Our product runs on Claude Sonnet 5, and these requirements aim to maximize both performance and token efficiency.

**R1. Effort.** Effort is the parameter that trades intelligence against token spend. Coding sessions run at `xhigh` or `high`.

**R2. Auto mode.** The product offers autonomous features, beginning with an auto mode, and reduces the number of interactions a user must supply before a task finishes.

**R3. Structured first turn.** Since later interactions are limited, the intake screen collects three things and sends them together in the first human turn:

| Field | Example entry |
|---|---|
| Task | Add pagination to the order history page |
| Intent | Long histories load slowly for frequent buyers |
| Constraints | Keep the current URL structure and add no dependencies |

*Rationale:* a well-specified, clear and accurate description given upfront can help maximize the autonomy and intelligence of Claude Sonnet 5 while minimizing the extra tokens used after user turns.

**R4. No drip-feeding by design.** The interface should not nudge users toward a vague one-line request that gets clarified over many messages.

*Rationale:* on Claude Sonnet 5, ambiguous or underspecified prompts delivered progressively across multiple user turns tend to lower token efficiency by comparison, and they sometimes lower performance too.